**Getting artboards on one canvas from Claude Code**

To have Claude draft a design as a set of artboards that share one canvas, give Claude Code a short brief describing it. The finished canvas is published to claude.ai as a Claude Design artifact. The command that does this is `/design`, followed by the brief:

```text
/design a settings screen for a mobile banking app
```

You need v2.1.265 of Claude Code or newer, on a plan with artifacts (Pro, Max, Ultra, Team, or Enterprise). Team and Enterprise organizations must also have the Design template enabled.